Marcus administers Claude Enterprise for an architecture practice. He is happy for staff to use Claude for Intune on their iPhones but wants the regular Claude apps closed to work accounts. The Mobile app restriction setting, available on Team and Enterprise plans, offers three choices:

- **No restriction:** Claude for iOS, Claude for Android and Claude for Intune all work.
- **Block unmanaged apps:** Claude for iOS and Claude for Android are blocked, while Claude for Intune keeps working.
- **Block all mobile apps:** none of the three can be used.

Block unmanaged apps matches his goal. Claude for Intune is available for iOS on Enterprise plans and must be set up beforehand. If Marcus skips that step, this option leaves his staff without any mobile app.